Showing a chatbot's answer beside the documents behind it requires the code to keep those documents after generation. The Python notebook in the Claude Cookbook's Claude and MongoDB RAG (retrieval-augmented generation) tutorial, dated March 6, 2024, does this with a pair of return values: the text generated by `claude-opus-5-5` comes first, and the compiled string of search results comes second. The caller unpacks the pair into two variables and can display each one. The function that hands back this pair is `handle_user_query(query, collection)`.

```python
response, source_information = handle_user_query(query, collection)
```